Overlapping confirmation prompts in a Go CLI

"Weird one. My command-line assistant uses Claude through the Go SDK's tool runner (beta). The `send_email` handler calls `approved(input.To)`, which asks yes or no in the terminal. When Claude requested three emails in one turn, the prompts got tangled together. I assumed each call waited for the previous one."

That assumption is the cause. In `BetaToolRunner`, handlers for one turn run concurrently, so when Claude asks for several tool calls at once, your `approved` function can be running several times in parallel. The handler is still the right home for the check, since the loop around the runner can't deny a call. What needs fixing is `approved` itself: write it to be safe under parallel calls, for example by guarding the terminal prompt with a mutex.